At a regional museum, the communications team notices that its Threads account performed differently this month than last. The director asks two plain questions at the staff meeting: what is working, and why did the overall numbers shift?

Those are the questions that `threads-account-audit` is meant for. It is one of the six skills in Threads Insights - Automations.app, a Claude marketplace plugin made by Automations.app. The skill reviews a Threads account's organic analytics when a team asks what is working or why overall performance changed. Two limits define its scope: the account has to be an authorized one, and the analytics under review are organic. The museum team adds the plugin through "Add to Claude" on its listing and brings the director's questions about its own authorized account to that skill.